A pause in a conversation changes which container serves an agent on self-hosted Claude Managed Agents with Docker Compose. Suppose the agent finishes a turn and you step away for five minutes. By then the container that ran its tools has exited, because it stops roughly one minute after the turn's end. Your next message to the same session gets a newly started sandbox container instead of the earlier one.